Darnell leads a small data team and has been studying model testing over his lunch breaks. He has reached the last lesson of his course, has a short gap before a meeting, and wonders whether the final check fits into it and whether anything marks the finish.

His course is "Introduction to evals" on Claude Academy (academy.claude.com), where evals means evaluations of model output. It has a single quiz, titled "Course quiz" and labeled "Quiz 1 of 1", so there are no other quizzes to schedule. The listed time is 10 minutes.

The course quiz sits in the part called "Quiz and next steps", right after the lesson "Evals in production: CI, batch, and drift". A completion badge follows the quiz as the next and last item in the course. Darnell needs to set aside about 10 minutes for the quiz.